**Q: Does the Zoom plugin have a full webhook server I can start from, and how is it configured?**

Yes. The Zoom plugin in the `partner-built` folder of the anthropics/knowledge-work-plugins GitHub repository has a rest-api skill example, `webhook-server.md`, that contains a complete production Express.js server for receiving Zoom webhooks. It takes the webhook secret from the `ZOOM_WEBHOOK_SECRET` environment variable and listens on `PORT`, falling back to 3000. Request bodies are parsed as JSON, and a middleware logs the timestamp, method and path of every request:

```javascript
const WEBHOOK_SECRET_TOKEN = process.env.ZOOM_WEBHOOK_SECRET;
const PORT = process.env.PORT || 3000;

// Middleware
app.use(express.json());

// Request logging
app.use((req, res, next) => {
  console.log(`${new Date().toISOString()} - ${req.method} ${req.path}`);
  next();
});
```